**A preview that never finishes**

*Sometimes a turn in my Claude Managed Agents session gets interrupted and the half-written preview hangs in my UI forever. How do I know when to give up, and when to stop reading?*

Use `span.model_request_end`. Once it arrives, no further deltas are coming, so close any preview whose buffered `agent.message` never showed up. After an error or interruption the buffered event might never come, but this span event still does. For the session-level stream, leave the loop on `session.status_idle`. In the Python SDK (Managed Agents beta), with `previews` as your dict of open previews, the cases inside `match event.type` are:

```python
case "span.model_request_end":
    previews.clear()
case "session.status_idle":
    break
```